**Briefing: the Code with Claude session on proactive agent workflows**

*Subject.* Code with Claude lists a session on building a proactive agent workflow with Claude Code. The session is about routines, a way of using Claude Code in which the tool starts on work ahead of the developer.

*The central claim.* The session description puts it this way: "Routines turn Claude Code into a proactive teammate that reads your repo and opens a PR before you've opened your laptop." In that sentence, "repo" means the developer's code repository and "PR" means a pull request. The claim names two actions, reading the repository and opening the pull request, and it places both before the developer has sat down to work.

*What attendees are promised.* The description makes three commitments to people who attend. They will watch one routine built end to end. They will learn the decisions that stand behind any routine, which the session groups under three headings: the trigger, the context, and the steering. They will also leave one command away from a first routine of their own.

*The command.* That command is:

```
/schedule
```

According to the session description, this single command is all that will separate an attendee from their first Claude Code routine once the session is over.